**Fetching user activity or single-day summaries in Rust**

For analytics about users in an organization, the Anthropic Rust SDK produces a `Page<AnalyticsUserActivity>` from `GET /v1/organizations/analytics/users`; the method behind it is `list(UserListParams)` on `client.organization().analytics().users()`. For single-day activity summaries, the item type is `AnalyticsSingleDayActivitySummary`, delivered as `Page<AnalyticsSingleDayActivitySummary>` from `GET /v1/organizations/analytics/summaries`. That second page comes from awaiting `list(SummaryListParams)` on `client.organization().analytics().summaries()`.

```rust
// params: UserListParams -> Page<AnalyticsUserActivity>
client.organization().analytics().users().list(params).await;
```